**Letting the server remove old tool output and tool images**

A tool that produces screenshots or charts leaves the client wondering how to get rid of them later. Stripping them locally breaks preserved thinking on the Claude API. Returning each image inside the producing tool's `tool_result` puts it where server-side context editing can clear it, just as it clears other old tool results. The option for clearing tool results is `clear_tool_uses_20250919`, available under the beta `context-management-2025-06-27`.